How soon a new Claude model reaches government users depends on the route. With Amazon Bedrock in AWS GovCloud, every model is authorized separately by AWS. With Anthropic's own FedRAMP High application, new models typically arrive shortly after they are released commercially, and an administrator decides which ones each user may access. That application is Claude for Government.